**I figured a self-hosted sandbox means Anthropic never sees what my agent's tools output, and that retention gets shorter. True?**

Neither part holds. In Claude Managed Agents (beta), tool results and the conversation history are sent to the Managed Agents service, which Anthropic operates, whether you use a cloud environment or a self-hosted sandbox. That path is how the model gets the result of each tool call.

Self-hosting the sandbox, the workspace where commands run, keeps its files and processes on your machines. It has no effect on the compliance coverage of Managed Agents, and it doesn't alter how long conversation history is kept. Both are the same across the two environment types.